**Why can't Claude use our workspace-wide connector in the channel we share with a vendor? It works in our other channels.**

That is expected in Claude Tag. Credentials inherited from the workspace or from the **Slack** page don't reach a channel shared with another company through Slack Connect. Members' personal connectors don't reach it either. What Claude does have there, once it's turned on, are connector credentials from bundles attached directly to that channel and from bundles attached specifically for Slack Connect channels. Claude can use those for anyone it answers in the channel, the vendor's people included, so attach only what you're willing to have used for them.